# How to narrow what Claude Code can read

With Bash sandboxing on, the operating system restricts the shell commands Claude Code runs, yet those sandboxed commands can read files in your home folder by default. These steps reduce that access.

**1. Check the version.** The key used in step 2 requires Claude Code v2.1.257 or later.

**2. Turn on the read block.** In a settings file, set `permissions.blockReadsOutsideWorkingDirectories` to `true`. Sandboxed commands are then limited in what they can read in your home folder and in common mount points, such as `/mnt`.

**3. Know what stays open.** Your working directories remain readable, along with some files that Git and Claude Code need. There are also cases in which the block skips sandboxed commands.

**4. Expect a change in the file tools.** Sandboxing covers commands run through the Bash, PowerShell, and Monitor tools and the programs they start. File and web tools such as Read, Edit, Write, WebFetch, and WebSearch run outside it and follow your permission rules. The key reaches the file tools anyway: once it is `true`, tools such as Read and Grep refuse most reads outside your working directories.

**5. Add rules for specific paths.** Claude Code can apply `Read(path)` deny rules from your settings files to sandboxed commands. For read paths, it is the deny rules that apply. Two other rule types can apply in both allow and deny form: `Edit(path)` for write paths and `WebFetch(domain:host)` for domains. Before you put a wildcard in a `Read(path)` or `Edit(path)` rule, check where wildcards work in sandbox paths.